**`ctx.elicit()` in the canonical fastmcp pattern**

`ctx.elicit()` is the method on fastmcp's `Context` that the canonical Python elicitation pattern in Anthropic's `build-mcp-server` skill uses to ask the user a question during an MCP tool call. It is awaited inside a `try` block with `response_type=bool`, and the tool then checks `result.action == "accept"` and `result.data`. An `except` clause catches `CapabilityNotSupported`, imported from `fastmcp.exceptions`, and returns the fallback.

```python
from fastmcp import Context
from fastmcp.exceptions import CapabilityNotSupported

@mcp.tool
async def delete_all(ctx: Context) -> str:
    try:
        result = await ctx.elicit("Delete all items? This cannot be undone.", response_type=bool)
        if result.action == "accept" and result.data:
            await do_delete()
            return "Deleted."
        return "Cancelled."
    except CapabilityNotSupported:
        return "Confirmation required. Ask the user to confirm deletion, then retry."
```